A prompt such as `Summarize the repo README` reaches a Claude Managed Agents session (beta) wrapped in three layers: a text content entry, inside a user message event, inside a list of events. From a terminal, that nesting is written inline as YAML:

```sh
ant beta:sessions:events send --session-id "$SID" > /dev/null <<'YAML'
events:
  - type: user.message
    content:
      - type: text
        text: Summarize the repo README
YAML
```

This heredoc, given to `ant beta:sessions:events send` in Anthropic's `ant` CLI with the session ID in `$SID`, is the kickoff of the interactive loop. It is sent after the event stream is open.